A platform engineer builds usage dashboards for her team's Claude Code sessions. She wants to see which slash commands people run and how cost varies with effort level, but her team's custom command names are hidden in the data.

Claude Code 2.1.117 added the fields she needs to its OpenTelemetry output. For slash commands, `user_prompt` events include `command_name` and `command_source`. An `effort` attribute appears on `cost.usage`, `token.usage`, `api_request` and `api_error`, on the condition that the model supports effort levels.

The hidden names are deliberate. Custom and MCP command names are redacted unless an environment variable is set:

```bash
export OTEL_LOG_TOOL_DETAILS=1
```

With that variable in place, her team's own command names are reported without redaction.